An application security analyst has spent a week writing a very long checklist for an AI agent that searches her company's code for flaws. She assumes more instructions mean more bugs found.

Anthropic found the opposite. In "Using LLMs to secure source code" (May 27, 2026), its guide to working with Claude Opus, Anthropic says frontier models benefit from increasingly simple prompts during discovery, the phase where models look for vulnerabilities. More prescriptive prompts make discovery worse: long checklists tend to reduce the model's creativity and generate fewer novel bugs.

Anthropic recommends rich context instead, available for the agent to load as needed: the threat model (the document defining what counts as a vulnerability), architecture docs and results of past scans. When the agent understands the trust boundaries and how the system is actually deployed, it can better identify vulnerabilities specific to that system.